**Which values does the API plug into its tab confirmation messages, Claude's input or my reported state?**

It depends on the member. In the browser use tool (`browser_toolset_20260801`), the Claude API writes the text for successful tab operations itself:

* `switch_tab` renders as `Switched to tab {tab_id}`, taken from the call's `input.tab_id`.
* `close_tab` renders as `Closed tab {tab_id}`, also taken from the call's `input.tab_id`.
* `new_tab` renders as `Created new tab with tab_id: {tab_id}, URL: {url}. It is now the current tab.`, taken from the entry marked `active: true` in the `browser_state` block your application returns.

For instance, a new active tab `tab-3` at `about:blank` produces `Created new tab with tab_id: tab-3, URL: about:blank. It is now the current tab.`